Snapshot tests for a public library's book-recommendation chatbot went red in mid-September 2026, although nobody had touched the code. Each diff showed a single new line in the Claude API response:

```json
"diagnostics": null
```

The chatbot's client attached the `cache-diagnosis-2026-04-07` beta header, which belonged to the cache diagnostics feature, to all of its calls. On September 18, 2026, responses to requests carrying that header began to include the `diagnostics` field every time. When a request had no `diagnostics` object, the field came back as `null`; previously it had been omitted in that case.

The fix is to refresh the snapshots and to test the field's value instead of its presence. Dropping the header does not restore the old shape: on September 23, 2026, cache diagnostics left beta and all `POST /v1/messages` responses began to include the field.